`obj[:prop]` is the bracket syntax that the Anthropic Ruby SDK supports on every parameter and response object. It reaches all fields, unknown ones included. The behavior comes from the shared parent class `Anthropic::Internal::Type::BaseModel`, which also supports pattern matching in the form `obj => {prop: prop}` for destructuring known fields.

```ruby
anthropic = Anthropic::Client.new
message = anthropic.messages.create(
  max_tokens: 1024,
  messages: [{role: "user", content: "Hello, Claude"}],
  model: :"claude-opus-5-6"
)

puts(message[:my_undocumented_property])
message => {content: content}
```